**I thought Auto-install in Claude for Government meant members were stuck with the plugin. One of ours deleted it. Will it come back?**

Not on that device. **Auto-install** is the install behavior that places a plugin on every member's Claude Desktop without the member doing anything, but members are still able to remove such a plugin. Once a member removes it, it stays removed on the device where they did so, even though Claude Desktop keeps syncing your organization's plugin list at startup and periodically afterward.

**Auto-install** therefore handles delivery for you without guaranteeing that every member keeps the plugin installed.